The limits language of the binder-gauntlet skill (anthropics/life-sciences repository) qualifies two kinds of evidence for designed protein binders. The first is agreement between co-folding models, the structure predictors that fold a binder together with its target. According to the skill, these models share training data, so their agreement is correlated evidence. The second is controls, the positives and negatives run through the identical protocol. The skill says that controls show the pipeline is not trivially fooled, and that they do not show the designs bind.